Token counts in a veterinary clinic's appointment-reminder service don't line up with the weekly report, and the developer wonders whether some calls were charged to another team's bucket.

Each Claude API response can settle the question. Its `anthropic-workspace-id` header confirms which workspace's usage, cost, and rate limits the request counted toward. The developer logs that ID and compares it with the `workspace_id` field in rows from the Usage and Cost Analytics API, here through the Python SDK:

```python
import anthropic

client = anthropic.Anthropic()

rows = client.beta.organization.analytics.usage.list(
    starting_at="2026-09-01T00:00:00Z",
    ending_at="2026-09-08T00:00:00Z",
    time_bucket_width="1d",
    workspace_ids=["wrkspc_01JwQvzr7rXLA5AGx3HKfFUJ"],
    group_by=["workspace_id"],
)

for row in rows:
    print(f"{row.starting_at} {row.group.workspace_id}: {row.usage.total_tokens}")
```

The match also works for the default workspace, because these rows carry the same ID as the header. Reports from the legacy Usage and Cost API differ: they show `null` as the default workspace's `workspace_id`.